**Q: Modeling retry costs in a spreadsheet. What valuation does fallback credit put on the cache, and what rate do I plug in for output and uncached input?**

Two rules cover your sheet. First, fallback credit values the cache at the 5-minute write price. Second, everything in the retry apart from the credited cached tokens is charged at the usual model prices, so output and uncached input use the fallback model's ordinary rates.

For background, fallback credit is a Claude Platform beta (`fallback-credit-2026-07-01`) that applies when a refused request is retried on another model with its credit token. The credited tokens, those the refused request read from cache, are billed at the fallback model's cache read price. That price is model-specific, so give each model its own row.